A protocol writer at a small biotech has to draft a study design for a new program. Her current method is a spreadsheet of older studies that she fills in by hand, copying outcome measures and entry criteria one trial at a time so that her draft matches what the field already does.

The ClinicalTrials.gov connector in Claude fits this job. It gives Claude access to the NIH/NLM registry of more than 500,000 trials, and Systematic Protocol Design & Endpoint Benchmarking is one of its example use cases: designing a new trial protocol from industry standards and precedent studies. As an individual user, she opens Settings > Connectors, finds "ClinicalTrials.gov" and clicks "Connect". She then asks Claude in plain language about the endpoints (outcome measures), measurement timeframes, investigators and eligibility criteria that earlier trials used.